**The memory tool runs client-side**

The Claude API memory tool is a client-side tool. Claude issues tool calls that request memory operations, such as viewing, creating or deleting a file, and the developer's application carries out those operations locally. Because execution happens in the application, the developer has complete control over where the memory data is stored and how it is stored.